**The two kinds of Claude API key**

An API key for the Claude API is a secret. You create it, and your code sends it along with each request. Claude Platform has two kinds, and each takes its name from its main job.

The *Developer API key* is for calling Claude. Messages, Files, and Managed Agents are examples of the APIs it works with. It comes in several types, among them personal keys and service account keys. A service account is a named identity in your organization that isn't a person.

The *Admin API key* is for running the organization. It works with the APIs that manage and report on an organization, such as the Admin API and the Compliance API. An Admin API key can't call Claude, so a program that sends messages through the Messages API with a key needs the Developer kind.

The labels in the Claude Console are shorter than these names. A Developer API key appears there as just an "API key", and such keys are listed on the **API keys** page. A developer looking for a key to call Claude will find it under that plain label.

One situation points directly to a Developer API key. Workload Identity Federation (WIF) lets code in CI, on a server, or in a cluster use short-lived tokens, but only if an identity provider gives the workload a signed token saying what it is. On a host that supplies no token of that kind, a Developer API key is the credential to use.